**The `actor` field on a requester entry**

`actor` identifies the member who asked for a directory connector in each entry returned by the Claude API's List Connector Request Requesters endpoint. Its value is an object with `"type": "user_actor"` and three identity fields: `user_id`, `name` and `email_address`.

```json
"actor": {
  "email_address": "email_address",
  "name": "name",
  "type": "user_actor",
  "user_id": "user_id"
}
```

Only requests from current members of the organization are listed. The endpoint is in the beta Connectors API (header `anthropic-beta: ce-connectors-2026-09-16`), which is open to Claude Enterprise organizations only and closed to those with HIPAA readiness enabled.